PR Steward, the Claude Code agent that pushes fixes to GitHub pull requests you open, doesn't always push as soon as it takes on a problem. It can wait before pushing a fix, for example while other checks on the pull request are still running. When it waits, it says so in a comment on the pull request.